While planning a new MCP (Model Context Protocol) client library, Hannah reads that servers can ask for some tool arguments to be copied into HTTP headers. Servers are free to skip it, so she marks it "nice to have" on the roadmap. Her library will offer both Streamable HTTP and stdio.

The optional part applies only to servers. Under SEP-2243 (created 2026-02-04, status Final), the `x-mcp-header` annotation in a tool's `inputSchema` is optional for servers, but clients MUST support it. When a tool definition marks a parameter with, say, `"x-mcp-header": "Region"`, a conforming client MUST mirror that argument's value into the header `Mcp-Param-Region`.

The exception covers her second transport: clients on other transports, such as stdio, MAY ignore the annotations entirely. Hannah therefore makes mirroring mandatory for Streamable HTTP and may leave it out for stdio. She checks the current MCP specification for requirements changed since the proposal was finalized.